**Who controls a repository's Claude Tag instruction files**

`CLAUDE.md`, `.claude/CLAUDE.md`, `.claude/rules/*.md`, and the skills in `.claude/skills/` are files in a GitHub repository, and anyone with write access to that repository can edit them. Their reach isn't limited to one Slack channel. Each Claude Tag session working in the repository receives them, whichever channel the request came from.